`error.details.error_code` is the field to read when a later request on a Claude API message thread returns a 404 error. Message threads are the beta feature in which the API keeps the conversation between requests. If the field is set to `thread_not_found`, the application sends the full conversation again and starts a new thread. That recovery depends on the application having kept its own copy of the conversation.